A tutoring marketplace plans to add a connector next month, and its authorization server will need a return address of its own. The team also hasn't settled on whether the homepage keeps its `www.`. The developer's instinct is to publish now and adjust later.

With Sign in with Claude, a beta service, both are better settled before publishing. The homepage's hostname should be final, and every redirect URI (an address the browser returns to after sign-in) should already be registered on the OAuth app in the Claude Console. Extra ones go on the **Settings** tab.

Timing matters because changes to a live app can start a review and limit sign-in. A redirect URI added afterward must also be on a proven domain, one whose control the organization has shown. At publishing time, only the homepage's domain needs proof.